**Q: My Claude Managed Agents coordinator has a `multiagent` block. Do I now open a separate session for every subagent?**

One session is enough. In Managed Agents (beta), the coordinator and the agents it delegates to run inside a single session, so your client creates one session and reads one stream. In the Python SDK, where `agent` is the coordinator and `env` is the environment you already created:

```python
session = client.beta.sessions.create(
    agent=agent.id,
    environment_id=env.id,
    async_tools={"type": "enabled"},
    budget={"type": "limit", "max_list_cost": {"amount": "2500", "currency": "USD"}},
)
```

This call references the coordinator and environment by ID, enables `async_tools`, and sets a spending cap. The budget amount is in cents, so `"2500"` means $25.00.